**Q: I'm wiring the Claude Code GitHub Action to Google Cloud's Agent Platform. I assume the project ID has to be hardcoded somewhere in the YAML?**

There's no need to hardcode it. The `google-github-actions/auth@v2` step, given `id: auth`, outputs the project ID, and the action step reads it into `ANTHROPIC_VERTEX_PROJECT_ID`. The value to replace is `CLOUD_ML_REGION`: change `us-east5` to your own region. The input `use_vertex: "true"` selects Agent Platform as the provider.

```yaml
- name: Authenticate to Google Cloud
  id: auth
  uses: google-github-actions/auth@v2
  with:
    workload_identity_provider: ${{ secrets.GCP_WORKLOAD_IDENTITY_PROVIDER }}
    service_account: ${{ secrets.GCP_SERVICE_ACCOUNT }}

- uses: anthropics/claude-code-action@v1
  with:
    github_token: ${{ steps.app-token.outputs.token }}
    use_vertex: "true"
    claude_args: '--model claude-sonnet-5'
  env:
    ANTHROPIC_VERTEX_PROJECT_ID: ${{ steps.auth.outputs.project_id }}
    CLOUD_ML_REGION: us-east5
```

`app-token` is an earlier step that generates a custom GitHub App token. Add `gha-creds-*.json` to `.gitignore` on each branch that Claude commits to, since `auth` writes a credentials file into the checkout.